**Q: Direct link to the tax ID setting in Claude Console?**

Go to platform.claude.com/settings/organization. That URL opens the Organization page, which is where an existing Claude Console organization's tax or VAT ID is added or edited. Log in to your API Console account first, then enter or modify the ID on that page and click "Save changes" to finish. The page is for organizations that have already been created. During sign-up, the ID goes into an optional field that appears after you enter an address eligible for tax purposes.